**What the Claude Code advisor receives and returns**

The advisor in Claude Code, a deprecated tool, is a second and typically stronger model that Claude consults during a task. On each consultation the advisor receives the full conversation, including every tool call and every tool result. It returns guidance, and Claude applies that guidance before continuing with the task. The main model therefore remains the one that carries the work forward after the advisor has answered.